The Google Drive integration gives Claude more information for a data visualization task than the raw data files provide alone. In the Claude app, a user enables the integration in addition to uploading the spreadsheet to be analyzed. Clicking the (+) button in the chat bar then lets the user browse files holding extra information worth including, such as a document of board presentation context and audience notes.